An independent app developer pays for a chat subscription and also calls the models from her own code. She wonders whether any subscription includes an allowance for that programmatic use. Claude's pricing page has a row marked as new, Monthly API credits, that answers this. Max includes $100/month, Ultra includes $200/month, and Team includes up to $500/month.

The other plans have none. Free and Pro are marked No, and so are Enterprise (self-serve) and Enterprise (sales-assisted). She is on Pro today, so she receives no monthly API credits. Moving to Max would bring $100 each month and moving to Ultra would bring $200. If her small studio took a Team plan instead, the $500 figure would be a ceiling, since Anthropic lists it as "Up to $500/month."